On a factory floor, a small display shows a three-word summary of each machine alert. The developer measured the Claude call, found it too slow even at `low` effort, and wants a reply with no reasoning at any stage.

On the Claude Messages API, setting `thinking.type` to `"disabled"` does this on a model that accepts the value. Claude Haiku 5.5 (`claude-haiku-5-5`) accepts it at `high` effort or lower. With `"disabled"`, Claude Haiku 5.5 doesn't think at any point in the turn, and the response holds only text and tool calls.

```python
client = anthropic.Anthropic()

response = client.messages.create(
    model="claude-haiku-5-5",
    max_tokens=1024,
    thinking={"type": "disabled"},
    messages=[{"role": "user", "content": "Summarize in three words: belt 2 motor is running hot."}],
)
```

This Python SDK call passes nothing in `thinking` except `type`. Quality drops on tasks with several steps, and Claude Sonnet 5.5 uses `"between_tools"` instead.